Whenever Claude finishes a turn in his documentation repository, a technical writer named Idris checks whether the changelog was updated and, if not, types a reminder. He wants that nudge automated, delivered as ordinary feedback and not as an error.

In Claude Code, a `Stop` hook or `SubagentStop` hook can return `additionalContext`, a string passed into Claude's context. For these two events it appears at the end of the turn as non-error feedback, and the conversation continues so that Claude can act on it:

```json
{
  "hookSpecificOutput": {
    "hookEventName": "Stop",
    "additionalContext": "The changelog has no entry for this change."
  }
}
```

Timing differs for `PostModelSwitch`, the event that runs after the session's model changes. Context returned from that hook arrives with the next request after the switch.